Claude Managed Agents has one set of general guides, and they were written about the Claude API. The Amazon Bedrock version (beta, operated by AWS) departs from them in several places. For instance, Amazon Bedrock has no environments API, no Skills API and no Files API for Claude Managed Agents. Review the list of Amazon Bedrock differences first, and follow a general guide only afterward.